# Worked example: Claude Code managed settings on a mixed Mac and Windows fleet

Priya administers developer laptops. The Macs are enrolled in Jamf, most Windows machines are enrolled in Intune, and there are a few Windows machines on which she cannot write machine-level registry keys. She needs to deliver Claude Code managed settings, the organization-wide settings deployed to every developer's machine.

**Macs and Intune machines.** These devices are already under MDM, so Priya picks MDM or OS-level policy. The Macs receive a macOS configuration profile through Jamf. The Intune machines receive a Windows `HKLM` registry value. Group Policy or a similar tool could deliver the policy as well. Claude Code reads this policy at startup and checks it for changes every 30 minutes.

**A starting point.** Rather than author the payloads from nothing, she opens the MDM examples repository at https://github.com/anthropics/claude-code/tree/main/examples/mdm, which holds starter templates for Jamf, Iru, Intune and Group Policy.

**The remaining Windows machines.** Since `HKLM` is out of reach there, Priya delivers the policy as a Windows `HKCU` registry value, the mechanism meant for that situation. Its timing matches the `HKLM` route: a read at startup and a check for changes every 30 minutes.

**A later request.** The data team asks for a policy of its own. An MDM profile or managed settings file applies one policy to everyone it reaches, so Priya builds a second profile and deploys it to the data team's Macs. Two alternatives exist: on an Enterprise plan, server-managed settings can give each group its own configuration, and a self-hosted Claude apps gateway delivers managed settings per IdP group.